**A task that needs two sites: what the network should permit**

If Claude's browsing task involves only `example.com` and `iana.org`, the browser's container should be able to connect out to those hosts and no others. DNS queries should go to the container's resolver and nowhere else. Private and link-local ranges should be unreachable over IPv6 as well as IPv4, `169.254.169.254` (cloud metadata) among them. IP-based rules need the two hostnames resolved when the container starts. Together these settings form the container egress policy recommended for the browser toolset, a beta feature of the Python and TypeScript SDKs.